**A parser that expected a bare list**

Sam is a junior engineer writing a small tool that prints colleagues' asks for more Claude budget. His code loops directly over the parsed reply, and it prints two field names where he expected a series of requests.

The reply is an object that wraps the list. The Claude API's List Spend Limit Increase Requests endpoint, `GET /v1/organizations/spend_limit_increase_requests` in the beta organization part of the API reference, returns two top-level fields. `data` is an array of `BetaSpendLimitIncreaseRequest` objects, one per request. `next_page` is a string or null and holds the cursor for the `page` query parameter. A trimmed response looks like this:

```json
{
  "data": [
    { "id": "id", "status": "approved", "type": "spend_limit_increase_request" }
  ],
  "next_page": "next_page"
}
```

Sam should loop over `data` and allow for `next_page` being null.